Blocking an action when a hook callback fails is a setting in the Python Agent SDK (`claude-agent-sdk`). Pass the value `"block"` when building the `HookMatcher` that holds the callback. The other accepted value is `"continue"`, and the field is `None` unless you set it. Its name is `on_failure`.

```python
async def check_bash(
    input: HookInput, tool_use_id: str | None, context: HookContext
) -> HookJSONOutput:
    ...

bash_matcher = HookMatcher(matcher="Bash", hooks=[check_bash], on_failure="block")
```